**Getting Claude Tag to answer again in one Slack channel**

When a team wants replies back in a single channel that says "Claude is disabled in this channel", the change is made by an Owner or a Claude Tag admin. At `claude.ai/admin-settings/claude-tag`, that person finds **Claude's access**, goes to its **Channels** tab, and picks the affected channel from the list. The channel's **General** tab holds the control to turn on, named **Enable Claude Tag in this channel**. Afterward, mentioning Claude there is the test, and getting a reply shows that the channel is enabled again.